Tomás, a data analyst, writes a Model Context Protocol (MCP) server in Python that hands out reports. He wants a record of which report was requested each time and has started designing his own helper for it.

Python's standard `logging` module already does the job of writing to stderr, the standard error stream. He creates a logger, builds the server with `MCPServer` from `mcp.server`, and logs inside the async function decorated with `@mcp.tool()`:

```python
import logging

from mcp.server import MCPServer

logger = logging.getLogger(__name__)

mcp = MCPServer("reports")


@mcp.tool()
async def fetch_report(report_id: str) -> str:
    """Fetch a report by id."""
    logger.info("Fetching report %s", report_id)
    return f"Report {report_id} is ready."
```

On the local stdio transport, the host application captures stderr automatically, and logs must stay off stdout. On Streamable HTTP, the client does not capture stderr.